Felix, a research engineer, bumped one library to a newer version in his environment. His manager then saw a record of one package removed and one added and asked what had been deleted.

Nothing was dropped; that is how the Claude Compliance API counts it. In an `environment_updated` activity from `GET /v1/compliance/activities`, the `packages` entry in `updates` treats a version change as one spec removed and one spec added:

```json
{
  "type": "packages",
  "previous_num_packages": 12,
  "current_num_packages": 12,
  "num_added_packages": 1,
  "num_removed_packages": 1
}
```

`previous_num_packages` and `current_num_packages` count the distinct package specs to install across every package manager, while `num_added_packages` and `num_removed_packages` count specs added or removed under any of them. The specs themselves are never recorded, so the entry alone cannot distinguish Felix's upgrade from replacing one package with another.